**Worked example: one conversation in the unified Claude experience**

Consider an analyst at a company on Claude Enterprise that has rolled out the unified Claude experience, the combination of Claude chat and Claude Cowork.

*Step 1: a simple question.* She opens a conversation on her laptop and asks what a moving average is. The conversation starts as a chat, as all of them do, and a question this simple gets a quick answer.

*Step 2: a task with files.* She then asks Claude to analyze a sales spreadsheet and build a deck from it. Because the task involves working with files, Claude continues in the cloud. Running code would trigger the same move. The agentic work takes place in a cloud session with its own isolated virtual machine. For Claude Enterprise, network egress (outbound traffic) from that session is off by default, and any connector credentials stay outside the sandbox.

*Step 3: closing the laptop.* She shuts the lid and leaves. The work keeps going, since it runs in a cloud environment that Anthropic manages and not on her machine.

*Step 4: picking it up.* Later she returns to the task on mobile, though web or desktop would serve as well. Claude returns the finished deck.

*What the admin considers.* The deck may have used more tokens than the opening question did, because agentic work can cost more tokens than a quick chat, depending on the task. Claude Enterprise admins manage this usage with four controls: Efficient mode, model entitlements, spend limits, and pooled group budgets.